Negative numbers are crashing the importer of a stock photo agency's caption search. The storage field holds bytes from 0 to 255, yet the compact vectors arriving from Voyage AI include values like -94.

Voyage AI is a third-party provider of embeddings, numerical vectors that represent meaning; Anthropic has no embedding model of its own. Its `output_dtype` parameter offers integer formats in signed and unsigned pairs:

- `int8` returns 1-byte integers from -128 to 127.
- `uint8` returns 1-byte integers from 0 to 255.
- `binary` returns `int8` integers holding bit-packed single-bit values.
- `ubinary` returns `uint8` integers holding bit-packed single-bit values.

The agency requested a signed type. For a field limited to 0 through 255, `uint8` replaces `int8`, and `ubinary` replaces `binary`. Availability differs by model, so the developer should confirm support in the Create text embeddings reference of the Atlas Embedding and Reranking API before switching.